A written Zoom SDK upgrade plan gives each version jump, called a hop, four fields:

```markdown
### Hop 1: <x.y.z -> x.y+1.z>
- Release notes:
  - <url>
- Breaking/deprecations:
  - <item>
- Required changes:
  - <item>
- Validation:
  - <item>
```

Above the hops, the heading `## Upgrade Plan: <product/platform>` introduces the current version, target version and source RSS feed. Below them come `## Deprecated -> Replacement Map`, `## Risks` and `## Rollback`. This layout is the Markdown output template of the SDK Upgrade Workflow in the partner-built Zoom plugin for Claude.